**Q: When a user uploads audio from the browser, I was planning to have my backend wrap it in JSON as a `data:` URI and pass that along to Zoom Scribe. Is that the normal approach?**

No. The Scribe runbook in the partner-built Zoom plugin for Claude addresses this case directly: for browser-uploaded files, the backend should forward to Zoom using `multipart/form-data`, and it should not use a JSON `data:` URI wrapper. The point appears among the runbook's quick probes, the short tests to run before deep debugging, so check the format of your backend's forwarded request early.